**Does defining an outcome in Claude Managed Agents only register the grading rules, or does it get the agent moving too?**

It starts the work as well. The agent begins as soon as the session receives `user.define_outcome`, the event that sets a graded goal. The event's `description` is the task that the agent works toward, and its `rubric` is what the result is scored against. With a description like "Build a DCF model for Costco in .xlsx", do not add a `user.message` as a kickoff. The exception is an outcome worded too generally to carry the needed input, such as "fixes the reported bug". There you send the `user.message` first and the outcome second, in one `initial_events` array.